Updates to `injection_location` act as a merge on an `environment_variable` vault credential in Claude Managed Agents (beta). The object's `header` and `body` booleans say where the stored secret is substituted in outbound requests, and an update alters just the ones it includes. The payload below ends body substitution while `header` keeps its current value. One limit applies to both create and update: a credential needs at least one enabled location, so a request that would leave both disabled returns a 400 error.

```json
{"injection_location": {"body": false}}
```